Getting Claude to use one's own calendar, drive or other connected tool in a Slack thread begins with an ordinary request to @Claude. On the first occasion that a request calls for such a connector, Claude checks with the requester, and after that it works with the connector in the thread. No installation step is involved in using personal connectors with Claude Tag (beta).